"Who actually presses the button?" asks the engineer at an auction house, who has cluster access and a newly added connector for the lot catalog. He wants an end-to-end trial of the company's Claude Enterprise MCP tunnel and has been trying to do it all from his terminal.

The test takes a member of the organization working in claude.ai, with the engineer watching the logs. The member does this:

1. Opens their connector settings in claude.ai and finds the catalog connector.
2. Clicks **Connect** to sign in.
3. Asks Claude to use one of the connector's tools, such as looking up a lot.

Timing matters for the engineer's half. He must check the log of `mcp-proxy`, the tunnel stack's proxy, within 2 minutes of the call, so the two should agree on a moment beforehand. A `request completed` line with status `200` or `202` for that call means the tunnel works.